Copying a request from a teammate's older admin script, a developer on a fitness-class scheduling app changes only the path so that it fetches the organization's machine identities. The request carries an Admin API key in `x-api-key`, and it is not accepted.

The Workload Identity Federation (WIF) endpoints of Claude Platform's Admin API authenticate differently. Service accounts, federation issuers and federation rules all live under `https://api.anthropic.com/v1/organizations/`, and none of them accept Admin API keys, even though other Admin API examples use `x-api-key`. Each request needs two things: the API version header and an OAuth access token with the `org:admin` scope, which curl sends in the `authorization: Bearer` header. Anthropic grants that scope only to users and service accounts with the admin role. From a terminal, the `ant` CLI obtains a short-lived token:

```bash
unset ANTHROPIC_API_KEY
ant auth login --profile admin --admin
export ANTHROPIC_AUTH_TOKEN=$(ant auth print-credentials \
  --profile admin --access-token)
```

This sign-in also makes `admin` the CLI's active profile in other shells.